The `retrieve` method under `client.beta.organization.claude_tag.bundles.plugins` takes a Bundle ID and returns that Claude Tag Bundle's plugins. A Bundle loads plugins into Claude's Slack sessions. In the Python SDK, the IDs are in `result.plugin_ids`:

```python
client = anthropic.Anthropic()

result = client.beta.organization.claude_tag.bundles.plugins.retrieve(
    "capp_011CZkZjLP1cWxj5EtMmdgbq"
)

for plugin_id in result.plugin_ids:
    print(plugin_id)
```

The method is part of the Claude Tag API, which is in beta and open to Claude Enterprise organizations only. The Admin API key needs `read:claude_tag`.